`otlpContentCapture` is the Claude Desktop on third-party (3P) setting that turns on content capture for the OpenTelemetry export. While it is on, exported records hold content such as what people type and what Claude answers. The records also identify the user. Storing them with a file exporter or S3 exporter does not confine the content to those files: every other exporter in the collector's logs pipeline receives the same content.